A music school's lesson-recap app lives in its own Claude Platform workspace. The project owner has become a bottleneck, creating credentials by hand for each collaborator, and wants people to make their own.

Three workspace roles can create Developer API keys in their workspace: Workspace Developer, Workspace Limited Developer, and Workspace Admin. Each can create a personal key scoped to that workspace, which acts as its owner, or a workspace key, which is legacy and not recommended for new integrations. Organization admins hold the Workspace Admin role in every workspace, so they can create both types anywhere.

Organization developers who are members of the workspace can also create personal keys scoped to it. Once collaborators have one of these positions, they create their own personal keys in the Claude Console, unless an organization admin has turned off key creation.